**Q: A proof says "f is entire of order ≤1, so by Thm 3.1…". If the function is labeled as belonging to the right class, the math-olympiad verifier can accept the citation, right?**

It shouldn't. Pattern 5, "Outside the hypothesis class", in the math-olympiad plugin's verifier_patterns.md (Anthropic's claude-plugins-official repository) says not to trust the label. For each example claimed to satisfy a theorem, the verifier re-derives the hypotheses from the definition: it writes out the hypothesis verbatim and checks inclusion from scratch.

Your sentence is the pattern's own example. There, Thm 3.1 needs f analytic in a full disk around 0, and a natural boundary on the imaginary axis blocks that. The pattern also warns about near-synonyms: "bounded" vs "bounded on the line", and "entire" vs "analytic on a domain".